The assessment step of `/ip-legal:takedown --respond`, in Anthropic's claude-for-legal ip-legal plugin, puts five questions to a DMCA takedown the user received:

1. Is there a license, whether negotiated, implied, Creative Commons, from a prior settlement or from an assignment?
2. Is the use fair use under the *Lenz* four factors (after *Lenz v. Universal*)?
3. Is the notice defective?
4. Did the host comply with §512(g) by giving notice and an opportunity to counter?
5. Is the sender a troll, with a repeat pattern of overbroad takedowns on the platform?